**`No call is running.` as the answer to `wait`**

`No call is running.` is the `content` that Anthropic recommends for answering a `wait` call when the message has no late result (a later `tool_result` for an earlier async call) and leaves no call running. With async tools on the Claude Messages API, an application that has nothing running sends the answer at once, because a hold could not produce any result.

```json
{ "type": "tool_result", "tool_use_id": "toolu_02", "content": "No call is running." }
```